A director at a mid-sized drug company has been asked by her board how other firms in the industry are using AI models in research and development. She wants to hear from the companies themselves, and she can only watch in the evenings.

Anthropic's webinar "Claude for Life Sciences: Accelerating Discovery from Hypothesis to Breakthrough" suits both needs. It is listed as on demand, so she is not tied to a scheduled session. Its subject, as Anthropic describes it, is how leading pharmaceutical companies and research institutions are transforming their R&D (research and development) operations with Claude, Anthropic's AI model. Anthropic also says viewers hear directly from life sciences industry leaders on how they are driving AI transformation at scale. She can find the webinar at https://claude.com/resources/webinars/claude-for-life-sciences.